**`system.message` events in Claude Managed Agents**

`system.message` is an event type in the Managed Agents beta that appends system-level context to a session. The added context covers the current turn and the turns after it. It travels in the same SendEvents envelope as a `user.message`, which is an object with an `events` array, and the event's `type` is `"system.message"`. The event works only when the agent's primary model supports it; Claude Sonnet 5, for example, does not.

```json
{
  "events": [
    {
      "type": "system.message",
      "content": [{ "type": "text", "text": "Keep answers under 200 words." }]
    }
  ]
}
```